"where should I run a blob of code" is a question that can come up while developing an idea with Claude. One plugin listing in the Claude marketplace claims to have the simplest answer to it: Sprites, which it defines as hardware-isolated execution environments, each a persistent Linux computer. The word "simplest" is the Sprites listing's characterization of its own product.